**We already have HIPAA coverage for Claude Code and Cowork in local mode. If we switch to the unified configuration, will half our settings get wiped?**

No. On a Claude Enterprise plan, moving from the Claude Code and Cowork (local mode) HIPAA configuration to the unified HIPAA configuration, the organization setting that lets one Business Associate Agreement cover more features, turns off only four settings, and only the ones that are on today:

- Network egress, unless an Owner accepted its terms. Your domain list is kept.
- The built-in GitHub integration, even if an Owner accepted its terms.
- "Always allow" for connector tools that make changes.
- Connectors whose terms no Owner has accepted. Their tool permissions change to Blocked.

If none of these is on, nothing you use today turns off.